Giving a Claude Managed Agents agent an MCP server's tools involves two entries on the agent, linked by a shared name. One entry declares the server, and the other is a tool entry that points back to it. In the Anthropic Java SDK (beta namespace), the first is `.addMcpServer(...)` and the second is `.addTool(...)` with a `BetaManagedAgentsMcpToolsetParams` whose `mcpServerName` repeats the server's `name`.

```java
var agent = client.beta().agents().create(AgentCreateParams.builder()
    .name("GitHub Assistant")
    .model(BetaManagedAgentsModel.of("claude-opus-5-6"))
    .addMcpServer(BetaManagedAgentsUrlMcpServerParams.builder()
        .name("github").url("https://api.githubcopilot.com/mcp/").build())
    .addTool(BetaManagedAgentsMcpToolsetParams.builder().mcpServerName("github").build())
    .build());
```